**Curl pattern for Get Messages Usage Report on Google Cloud (Anthropic managed)**

Get Messages Usage Report returns an organization's Messages API usage in time buckets. On Google Cloud (Anthropic managed), the curl call looks like this:

```bash
curl -G https://claude.googleapis.com/v1/projects/$ANTHROPIC_GOOGLE_CLOUD_PROJECT/locations/global/claudeOrganization/invoke/v1/organizations/usage_report/messages \
    -H 'anthropic-version: 2026-10-21' \
    -H "Authorization: Bearer $(gcloud auth application-default print-access-token)" \
    -d 'starting_at=2024-10-30T23:58:27.427722Z'
```

The project comes from `ANTHROPIC_GOOGLE_CLOUD_PROJECT`, the bearer token comes from `gcloud`, and `starting_at` is an RFC 3339 timestamp. Because the endpoint is in the legacy Usage and Cost API, new integrations should call `GET /v1/organizations/analytics/usage`.